**A token total that is short by one thinking block**

An application on Claude Fable 5.1 trims an old tool result, replays a later thinking block and counts tokens. The Claude API replies 200, yet the total does not include that block. The trim changed the history that the block was bound to, so the block failed the preserved-thinking check and was left out rather than causing an error. This is how `/v1/messages/count_tokens` behaves when `prefix_mismatch_behavior` is "drop_block"; under "error" the same request would receive a 400.